**Telling Claude Code both when and what**

Reusable policy instructions for Claude Code have to answer two questions: in which situations do they apply, and what should be done in those situations? A skill answers both in one file. The triggering conditions go in the frontmatter and the actual instructions go in the body. That file is named `SKILL.md`, and the folder that holds it is the skill.